# Troubleshooting: 400 errors after switching from Claude Haiku 4.5 to Claude Haiku 5.5

**Symptom.** An integration written for Claude Haiku 4.5 starts failing, or returns unexpected content, once the model ID becomes `claude-haiku-5-5`.

**Background.** Claude Haiku 5.5 launched on October 7, 2026, as Anthropic's most capable model tuned for high-volume and latency-sensitive work. It offers a 1M token context window, up to 128k output tokens, and adaptive thinking with the effort parameter. You can reach it on the Claude API, Claude in Amazon Bedrock, Claude Platform on AWS, Claude Models on Google Cloud (Google managed), and Claude in Microsoft Foundry.

**If the request returns a 400 error,** look for each of these, since any one of them can be the cause on Claude Haiku 5.5:

- Manual extended thinking, configured with `budget_tokens`.
- The sampling parameters `temperature`, `top_p`, or `top_k`.
- Assistant message prefill, where your request supplies the start of Claude's reply.
- Thinking blocks sent back after you changed `system`, `tools`, or earlier turns.
- The computer use tool version `computer_20250124`. Replace it with the `computer_toolset_20260801` toolset on the Claude API and Google Cloud, or with `computer_20251124` on Amazon Bedrock.

**If the request succeeds but parsing breaks,** check whether your code assumes that a response opens with text. Adaptive thinking is on by default for Claude Haiku 5.5, so `thinking` blocks can come first.

**If the `thinking` blocks have no text,** that is the default behavior on Claude Haiku 5.5. Set `thinking.display` to `"summarized"` to receive their text.

**If token counts rose for prompts you did not edit,** the tokenizer explains it. Claude Haiku 5.5 produces more tokens for the same text than Claude Haiku 4.5 did.